A parking garage operator summarizes maintenance tickets with Claude from a Go service. The team wants a slow try abandoned quickly so another can start, and also wants a firm stop for the whole operation. Their current solution is a goroutine with two hand-built timers.

The Anthropic Go SDK covers both needs. A context timeout bounds the request including all retries, and it does not start over when a retry begins. `option.WithRequestTimeout()` sets the limit for each attempt.

```go
ctx, cancel := context.WithTimeout(context.Background(), 5*time.Minute)
defer cancel()

message, err := client.Messages.New(
	ctx,
	anthropic.MessageNewParams{
		MaxTokens: 1024,
		Messages: []anthropic.MessageParam{
			anthropic.NewUserMessage(anthropic.NewTextBlock("Summarize ticket 88: gate arm stuck")),
		},
		Model: anthropic.ModelClaudeOpus5_6,
	},
	option.WithRequestTimeout(20*time.Second),
)
```

Each attempt here gets 20 seconds, and everything together gets 5 minutes. By default the SDK retries up to two times, for three attempts in all.